**Two possible triggers for a deployment run**

A Managed Agents deployment run in the Claude API beta has one of two kinds of trigger: it came from the deployment's cron schedule, or it was started manually. The API expresses that distinction with the strings `"schedule"` and `"manual"`, and the type that holds them lists no third option.

```
BetaManagedAgentsTriggerType = "schedule" or "manual"
```

In the Deployment Runs reference, this two-value type for stating what triggered a run is called `BetaManagedAgentsTriggerType`.